**Q: I want my Android app's Zoom meeting screen to look like my own, so I figured I'd start with custom UI on day one. Is that what the Zoom plugin's guide recommends?**

No. The Meeting SDK Android Guide in the partner-built Zoom plugin for Claude, hosted in the GitHub repository anthropics/knowledge-work-plugins, puts the default UI first. Right after initializing and authenticating the Zoom Meeting SDK, its second step is "Get first successful join in default UI." Custom UI does not appear until step four, after feature flags/settings and error handling have been added, and it carries a condition: "Move to custom UI only for required UX control." The guide therefore treats custom UI as a later move, made only when control over the user experience is required.